**Code injection risk when tool output reaches running code**

Text fetched from an outside source, or supplied by a user, may contain executable commands or fragments of code. That becomes an injection hazard if the text is later interpreted or executed. On the Claude API, the concern arises for user-defined tools invoked from Claude's own script, since each result arrives there as a string with arbitrary content that the execution environment could process. Validating externally sourced results is thus the recommended practice for programmatic tool calling, the feature that lets code in the code execution tool (`code_execution_20260120` or newer) call tools.